**Am I right that Common Room prospect lists from Claude put the strongest accounts at the top and warn about stale data?**

That matches the instructions in the Common Room plugin's prospect skill. Claude is told to sort by signal strength or fit score where those are available, not alphabetically. It is also told to flag any results where data is thin or where the most recent signal is older than 90 days.

A further rule limits what appears in the table: Claude shows only what the query returned, and writes "—" for missing fields. If a company's revenue wasn't returned, that cell holds "—". The "where available" condition matters because `ProspectorCompany` records, for companies not yet in Common Room, have no signals or scores.